Kwame, a bookkeeper on Claude's Max plan, has two vendor keys in front of him. One vendor's guide shows the word "Bearer" before the key, and the other shows "Basic." He is unsure whether to type those words himself.

Both vendors host remote MCP (Model Context Protocol) servers, which Kwame adds to Claude as custom connectors with "API key" as the sign-in method. For each, he pastes the key and picks how to send it under Send as. With "Authorization: Bearer," Claude adds "Bearer" for him, so he pastes only the key. For any other prefix, such as "Basic," he chooses "Authorization (no prefix)" and includes the prefix himself. These choices also appear on Pro, and when a connector is added for a Team or Enterprise organization.